A complaint arrived this morning at a software company, and a newly hired litigation attorney wants a quick rundown before anyone has entered it into the team's records.

The `matter-briefing` skill in the litigation-legal plugin of Anthropic's claude-for-legal repository will not give him one yet. It has a conflicts gate that it calls unbypassable: before briefing, Claude is told to check the matter log, `_log.yaml`, for the matter's slug (its short name). If the slug is absent, Claude is to refuse and route the user:

> "I don't see [matter slug] in the matter log. Run `/litigation-legal:matter-intake` first so the conflicts check runs and the matter workspace is set up. I won't build a briefing on a matter that hasn't been intaken — the conflicts check is the gate."

His path is to run `/litigation-legal:matter-intake` first, then ask for the briefing.